Managing cost when building on the Claude Platform can draw on four methods: task budgets, batch processing, prompt caching, and effort levels. Anthropic lists these together among the things attendees will learn in an on-demand session with Brad Abrams and Jeremy Hadfield, the webinar titled "Building on the Claude Platform: Claude Fable 5 and model orchestration patterns."